Getting new Claude Code sessions back onto auto mode's server-side checks takes one more step after the gateway starts letting the checks through. Look for a setting of yours that disabled them and delete it if it is present: `CLAUDE_CODE_AUTO_MODE_SERVER=0`. Sessions started after that rely on the server's checks again. The variable is only temporary, and a later release of Claude Code may remove it.